**Getting the gateway's egress allowlist into sessions started by Claude Desktop**

Claude Desktop can launch Claude Code sessions. In an organization that runs a Claude apps gateway (Anthropic's self-hosted gateway with SSO sign-in), Claude Desktop can hand those sessions the egress allowlist that the gateway defines. The setting that permits this handoff is `parentSettingsBehavior` with the value `"merge"`. Administrators add it to the per-OS managed settings file, the same file that carries `forceLoginMethod` and `forceLoginGatewayUrl`:

```json
{
  "parentSettingsBehavior": "merge"
}
```